Anthropic's binder-gauntlet back-tests page divides immunogenicity, the tendency of a protein to provoke an immune response, into two parts. One part is computable, namely T-cell epitope content and aggregation, but the page does not compute it. The other part consists of impurities, route, target biology and pre-existing antibodies, which the page describes as decisive and not computable.